**I never set effort and just take the default. Some of my requests also ask for fast mode. Can I leave both alone on Claude Opus 5.6?**

It depends on your current model. Set the effort level explicitly if you come from Claude Opus 5, 4.8, 4.7, 4.6, or 4.5, Claude Sonnet 5.5, or Claude Sonnet 5. Claude Opus 5.6's default effort is lower than that of Claude Opus 5, 4.8, and 4.7. A given level also doesn't mean the same amount of thinking on every model, so start at `medium` and test several levels.

As for fast mode, review the requests that ask for it if you are migrating from Claude Opus 5.5, Claude Opus 5, or Claude Opus 4.6.